**Removing the Developer menu from Claude Desktop**

Someone who enabled Developer mode in Claude Desktop, for example to configure third-party inference, can switch it off again, and the **Developer** menu disappears once the app has been quit and reopened. The change is made before that restart, in a file reached through **Developer → Open Developer Config File**. Deleting that file is one option. The other is to save it with its `true` value replaced, so that the `allowDevTools` entry reads:

```json
"allowDevTools": false
```